Can the failure text from a workflow run go into your logs? In Claude Managed Agents (beta) it can. When a run (the server's background execution of an agent-written workflow program) ends in failure, its final event carries a message that is safe to log, next to a type for the failure. You find both at `result.error` on `workflow_run.status_ended`. A run that hit its lifetime limit, for instance, ends with a `result` shaped like `{"type": "error", "error": {"type": "timeout_error", "message": "..."}}`, so a logger would record `result.error.type` and `result.error.message`.